In the anthropics/claude-code-playground repository on GitHub, the `claude-code/` directory has five subdirectories:

- `hooks/`: hook examples, one folder per hook
- `claude-md/`: real `CLAUDE.md` files with commentary
- `settings/`: `settings.json` examples
- `workflows/`: end-to-end personal setups, one folder per person or workflow
- `mods/`: plugins that change what Claude Code does or draw their own UI

A separate top-level directory, `skills/`, holds reusable skills that are not in the official marketplace.